`https://auth.claude.com/v1/oauth/par` is the pushed authorization request endpoint of Sign in with Claude (beta). It takes a JSON POST from your back end. No SDK covers `auth.claude.com`, so this Python example uses `httpx`. Here `AUTH` is `"https://auth.claude.com"`, `JWT_BEARER` holds the assertion type, and `client_assertion()` returns the JWT from your identity provider.

```python
response = httpx.post(
    f"{AUTH}/v1/oauth/par",
    json={
        "response_type": "code",
        "client_id": CLIENT_ID,
        "redirect_uri": REDIRECT_URI,
        "scope": "openid email",
        "state": state,
        "nonce": nonce,
        "code_challenge": code_challenge,
        "code_challenge_method": "S256",
        "client_assertion_type": JWT_BEARER,
        "client_assertion": client_assertion(),
    },
)
```